**Anthropic signs the MCP tunnel artifacts, so my deployment tools are already protecting me, aren't they?**

No. Anthropic's release workflow does sign the Helm chart, `tunnel-gateway` and `tunnel-client` for the Claude Enterprise MCP tunnel, but Helm, Argo CD and Docker never look at those signatures. You run the check yourself with cosign 3 or later, and you repeat it ahead of each install and each upgrade.

The check also has a boundary. It covers the published chart and images only. An image that you build, for example to add a forward proxy's CA certificate, carries no signature from Anthropic, so verify the published image first and then build on the digest that passed.